**Self-test: OpenTelemetry tracing for Claude API calls in Java**

**1.** A program makes a call through the Anthropic Java SDK at startup and registers its OpenTelemetry tracer provider, the object that produces spans, afterward. The team wants that startup call traced. What must change?

**2.** An environment variable selects one content mode for traces, and the JVM system property `anthropic.openTelemetryTracesContentMode` selects another. Which applies?

**3.** A developer wants to pass custom options through `.openTelemetry(...)` without discarding what `fromEnv()` read. Where should the options start?

**4.** A job calls the Claude API with a plain `HttpRequest.Builder` and no Anthropic SDK. How do the API spans join the job's trace?

**Answers**

**1.** Registration has to move earlier. The provider must be in place before the first call that should be traced.

**2.** The system property applies. It overrides the environment, as do `anthropic.openTelemetry` and `anthropic.openTelemetryTracesMaxContentBytes`.

**3.** They should start from `OpenTelemetryOptions.fromEnv()`, followed by `.toBuilder()`, which preserves those values:

```java
var envOptions = OpenTelemetryOptions.fromEnv();
var options = envOptions.toBuilder().tracerProvider(tracerProvider).build();
```

**4.** The job writes the active span's trace context into the headers of the request:

```java
W3CTraceContextPropagator.getInstance().inject(Context.current(), requestBuilder, HttpRequest.Builder::header);
```